**"Active users" vs. "Members with usage" in Claude for Government tenant analytics: same thing?**

They measure different things. On the **Analytics** page (beta) in the tenant admin portal, **Active users** are users whom Claude answered at least once in the date range. **Members with usage** are users with any usage at all in the range, and opening Claude Desktop counts as usage.

Take someone who opened Claude Desktop during the range but never got an answer from Claude. That person counts under **Members with usage** and doesn't count under **Active users**. If you want to report how many people Claude actually answered, use **Active users**.